**Q: I keep seeing bracketed tags like VERIFY and CITE NEEDED in a privilege log review from the claude-for-legal plugin. How do they differ?**

The privilege-log-review skill in Anthropic's litigation-legal plugin defines three markers for its output:

```
[VERIFY: factual assertion about document/custodian/date]
[UNCERTAIN: close privilege call / waiver scope / doctrine question]
[CITE NEEDED: rule, local variant, or authority supporting a call]
```

`[VERIFY]` attaches to a statement of fact about a document, its custodian or its date. `[UNCERTAIN]` marks a legal judgment that remains open: a close privilege call, the scope of a waiver, or a question of doctrine. `[CITE NEEDED]` shows where a call still needs support from a rule, a local variant of a rule, or another authority.